`summary_stats.json`, required by the Clinical Trial Forecast skill's `sim_finalize` prompt (anthropics/life-sciences), must include at least: PTS (probability of success) overall with its 95% Monte Carlo interval, PTS efficacy-only, probability of operational failure, conditional power at point estimates, and the true placebo-adjusted effect for each primary or co-primary endpoint (median and 95% interval). Also required are P(true effect > 0), P(true effect < half the phase 2 estimate), P(true effect below the powered-for effect) if known, the observed effect conditional on success, the reference-class base rate, and any second-trial or head-to-head probability the model reports.